Citation verification is the closing heading in the memo template of subpoena-triage, a skill in Anthropic's claude-for-legal litigation-legal plugin. It states that every rule reference, case, statute and regulation in the triage is AI-generated and unverified. Before relying on a cite, especially in objections, a motion to quash or correspondence with the issuing party, the reader should check accuracy, good-law status and local variants in a legal research tool such as Westlaw, CourtListener, Trellis, Descrybe or the firm's platform. The template warns that fabricated or misquoted citations in filed documents have resulted in sanctions.